Monday's support queue at an online fitness service holds four tickets for Deshawn. One member's payment did not go through, another wants a cheaper plan, a third asks to take a break for the summer, and the last wants to leave altogether.

The service keeps its subscriptions in Paddle, and the Paddle listing on the Claude marketplace describes an agent handling each kind of ticket. The agent first connects over HTTPS to the Paddle MCP server, which is the remote, hosted server behind the plugin. According to the listing, it can then investigate failed payments and resolve billing issues. It can also process subscription upgrades, downgrades, pauses, and cancellations.

Deshawn's queue maps onto that list: the first ticket is a failed payment to investigate, the cheaper plan is a downgrade, the summer break is a pause, and the departure is a cancellation.